Which computer use declaration works with Claude Haiku 5.5 depends partly on the platform. On Amazon Bedrock, `computer_20251124` paired with the `computer-use-2025-11-24` beta header is accepted as an additional choice. The tool from Claude Haiku 4.5, `computer_20250124`, is not usable with the newer model and leads to a 400 error. The standard way to enable computer use on Claude Haiku 5.5 is the `computer_toolset_20260801` toolset.